**A pairing session: preparing a first workflow run on Claude Managed Agents**

Dana has turned on dynamic workflows, the beta feature that lets an agent write a program (a workflow) to run many agents. Luis has built on it before.

**Dana:** What should I see on the session's event stream if all goes well?

**Luis:** First `workflow_run.created`, with the run's name and `phases`, then `workflow_run.status_running`. After that come phase events, plus a `session.thread_created` carrying the run's `workflow_run_id` for each thread the run creates. The run closes with `workflow_run.status_ended` and `result: {"type": "completed"}`. The agent then gives its answer, and `session.status_idle` arrives with `end_turn`.

**Dana:** How does a failure look?

**Luis:** The same closing event arrives with a different `result`:

```json
{"type": "error", "error": {"type": "timeout_error", "message": "..."}}
```

You can write that `message` to your logs, because it's safe to log.

**Dana:** One of my tools adds a row to a report on each call. Is that a problem?

**Luis:** It can be. A run may create more than one thread for the same piece of work, so that tool might be called twice for one item. Change it so that a repeated call does no harm.

**Dana:** I'd also like to read the program the agent wrote.

**Luis:** Ask for it, but wait for two things: the run has ended, and the session is `idle`. Then send a `user.message` with this text:

```text
Print the workflow that you started the run with, word for word, in one code block. Do not start another run.
```

The second sentence tells the agent that you want the existing workflow printed and no new run started.